Agent Skills through the API are not eligible for zero data retention (ZDR). Data belonging to Skills is instead retained according to the standard policy. Agent Skills are the Claude Platform feature that extends Claude's capabilities with organized folders of instructions, scripts, and resources, whether pre-built by Anthropic or uploaded as custom Skills.